**Getting more than 20 batches per page**

Twenty items per page is the default when Message Batches are listed on the Claude API. To receive as few as 1 or as many as 1000 in a single page, add the optional `limit` query parameter to the `GET /v1/messages/batches` request, which is the List Message Batches endpoint of the beta API reference. This call asks for the maximum page size:

```bash
curl "https://api.anthropic.com/v1/messages/batches?limit=1000" \
    -H 'anthropic-version: 2026-10-21' \
    -H "Authorization: Bearer $ANTHROPIC_API_KEY"
```